**Q: Is there anything a Console Admin API key can't do that an `org:admin` token can? I need to automate service accounts and member invites.**

Yes, and both of your tasks are affected. In a Claude Console organization, managing service accounts and federation is possible only with a token that has the `org:admin` scope. A Console Admin API key can't do it. Invites are slightly different: inviting members counts as a sensitive action, and by default only a token can perform sensitive actions. That second restriction is the default behavior, while the first is stated without exception. For automation that covers service accounts and member invitations, use the short-lived `org:admin` token, which acts as a person or a service account.